**Does Anthropic have a course on getting a whole team to work with AI agents, as opposed to each person using them alone?**

Yes. Claude Academy offers "Building Effective Human Agent Teams (Beta)", which covers exactly that move. The course explores the benefits of going from single-player AI, where a person asks AI for help with tasks and treats it as a trusty assistant, to multiplayer AI, which looks more like building a team of humans and agents. It also teaches you how to get your team ready for the change. The course carries a Beta label, and you can find it at https://academy.claude.com/courses/building-effective-human-agent-teams.